**Is something broken? In Claude Docs I press Enter on a tab in the list beside my text, and the tab opens, but my focus doesn't move into it.**

That's the expected behavior. When the list of doc tabs (a doc's own tabs) is shown beside the text, Return (Enter on Windows) or Space opens a doc tab and focus stays in the list. Headings act differently: Return or Space on a heading moves you to it in the text.

To see what's under a row, press the Right arrow. It shows the row's subtabs and, on the doc tab you're on, its headings, provided it has two or more. The Left arrow hides them again.